A support engineer notices that an alert stayed silent during an outage and suspects someone left it muted. He needs to find what is silencing it and cancel that.

Datadog silences monitor notifications through downtimes. The `datadog-api` skill in Anthropic's claude-tag-plugins repository lists the calls. `GET /api/v2/monitor/{monitor_id}/downtime_matches` returns the active downtimes affecting a monitor. `GET /api/v2/downtime` lists downtimes and accepts `current_only` and `include=created_by,monitor`. On `/api/v2/downtime/{id}`, GET fetches, PATCH updates and DELETE cancels.

The DELETE returns `204 No Content`, so he adds a curl flag that prints the status code and shows whether it succeeded:

```bash
curl -X DELETE "${DD_API}/api/v2/downtime/{id}" \
  -H "DD-API-KEY: ${DD_API_KEY}" \
  -H "DD-APPLICATION-KEY: ${DD_APP_KEY}" \
  -w '\n%{http_code}\n'
```

Here `${DD_API}` is the API host, such as `https://api.datadoghq.com`.